"In order to access this model, your organization or workspace must have data retention enabled" appears in a Claude API response when two conditions meet. First, the requested model is one of those that require 30-day data retention. Second, the caller's legacy zero data retention arrangement, known as Legacy ZDR, does not extend to that model. On Claude Mythos models the status is 404 with `not_found_error`; on the other affected models, the data retention required error is a 400 `invalid_request_error`.